**The three kinds of Claude API tools**

*New here. The list of tools is long. Is there a simple way to sort them?*

Ask who writes the schema (the description of a tool's inputs) and who runs the call. That gives three groups in the Claude API.

- **Your own tools:** you author the schema, and each call executes in your application.
- **Anthropic-schema client tools:** Anthropic publishes the schema, but execution is still your application's job. The bash tool is one example.
- **Server tools:** these execute on Anthropic's infrastructure, so your application needs no handler code. Web search is one example.

The first two groups are both client tools: Claude returns a `tool_use` block, and you send back a `tool_result`.